**An empty lookup and a six-minute window**

A music-licensing startup spots odd behavior from a royalty-matching session on self-hosted Claude Managed Agents, shortly after the session ended. The developer searches the Kubernetes cluster for its sandbox, gets nothing back, and assumes that the code is gone.

The empty result has another explanation. The dispatcher, the component that starts sandboxes on Kubernetes, deletes a session's sandbox minutes after the session ends. The pod can outlast that object. While it shows `Terminating`, its code can keep running for up to 6 minutes on a `Ready` node, and with no time limit if the node isn't `Ready`.

He looks at the pods and their nodes instead:

```bash
kubectl -n cma get pods -l anthropic.com/role=sandbox -o wide
```

If one of the `Terminating` pods belongs to the session, he ends its processes. Another delete doesn't always end it sooner.